A task list drifts out of date when new assignments land in a project tracker, due dates pass, unfamiliar people or projects appear, and todos get buried in chat and email. In Anthropic's anthropics/knowledge-work-plugins repository on GitHub, the productivity plugin handles these cases with one skill. It brings tracker assignments into the markdown task file `TASKS.md`, triages overdue or stale entries, fills in what memory lacks, and can scan broadly for uncaptured todos. That skill, which works from the user's current activity, is named `update`.